**I tried Claude Managed Agents in its launch week and concluded it had no memory feature. Did I miss something?**

You were simply early. Claude Managed Agents, Anthropic's fully managed harness for running Claude as an autonomous agent, launched in beta on April 8, 2026. Memory followed about two weeks later: it became available on April 23, 2026.

Memory was released in beta, under the standard `managed-agents-2026-04-01` beta header. That is the same value the April 8 launch required on all Claude Managed Agents endpoints, so the code from your first experiment already sends the header that the memory beta used. The "Using agent memory" guide holds the full integration steps.